**I have an ID starting with `apc_` and another starting with `capp_`. Which goes where when deleting a Claude Tag credential in Python?**

The `apc_` value identifies the credential and is the first, positional argument. The `capp_` value identifies the Bundle that holds it and goes in the `bundle_id` keyword:

```python
import anthropic

client = anthropic.Anthropic()

deleted = client.beta.organization.claude_tag.bundles.credentials.delete(
    "apc_01SvpyRQK3nN6eH9uhRA7n1q",
    bundle_id="capp_011CZkZjLP1cWxj5EtMmdgbq",
)

print(deleted.bundle_credential_id)
```

This call belongs to the Claude Tag API, a beta for Claude Enterprise organizations only, and the Enterprise Admin API key in `ANTHROPIC_API_KEY` needs the `write:claude_tag` scope. It works for credentials that aren't read-only; read-only ones are deleted in claude.ai. There's no undo, so keep a copy of the secret if you may need it.